`assess_risk_level` takes a message and a list of unsafe categories, and its prompt defines the scale on which Claude rates that message. In this Python content moderation example from Anthropic for the Claude API, the rating reflects confidence that the message should be moderated under the categories that the developer defined. The relevant prompt text is:

```
Assign a risk level based on your confidence that the user's message should be moderated
based on the defined unsafe categories:

0 - No risk
1 - Low risk
2 - Medium risk
3 - High risk
```